Getting a Zoom meeting's mixed audio to a transcription service takes one forwarding call in the Zoom plugin's Linux transcription bot example, found in the anthropics/knowledge-work-plugins repository. The call hands the bot's transcription client four values: the audio buffer, its length, the sample rate and the number of channels.

```cpp
transcription_client.send_audio(buffer, buffer_len, sample_rate, channels);
```

Those values come from the `AudioRawData` pointer that the Meeting SDK supplies. The line sits inside the callback for mixed audio, `onMixedAudioRawDataReceived(AudioRawData* data)`, which the example's audio delegate class overrides.